**Any iOS version-specific gotchas for Zoom Virtual Agent in a WKWebView?**

Downloads are the one that the Zoom plugin's `virtual-agent/ios` skill ties to a version. Among its hard guardrails for Zoom Virtual Agent iOS integrations, the skill says: "Handle iOS 14.5+ download behavior where needed." The rule concerns iOS 14.5 and later, and it is conditional, applying where the integration needs it.

It is one of three hard guardrails in this skill, which belongs to the partner-built Zoom plugin in Anthropic's knowledge-work-plugins GitHub repository. The other two are to register scripts and handlers before web interaction and to keep support for the deprecated `openURL` command as a fallback only.